**Q: It looks like stopped sandboxes in the OpenShell quickstart for Claude Managed Agents just pile up until I remove them myself. Is that true?**

Yes. A stopped sandbox keeps `/workspace` for its session's next message, and the quickstart never removes it automatically. When no session is live, this command deletes all of the quickstart's NVIDIA OpenShell sandboxes together with their logs:

```sh
openshell sandbox delete $(openshell sandbox list --selector app=shs-openshell --names)
```

The inner command lists the names of sandboxes matching the selector `app=shs-openshell`. If no sandboxes are left, the delete stops with `required arguments were not provided`, and that error is harmless.